A Claude Managed Agents tool call can stop and wait for your approval even though its permission policy lets the server decide. This happens when the server evaluates the call under the `auto` policy, comes to no determination and holds the call. The tool-use event then has `"ask"` as its top-level `evaluated_permission`, and its `evaluation` gives the reason code `indeterminate`:

```json
{"type": "auto", "evaluated_permission": {"type": "ask", "reason_code": "indeterminate"}}
```

Send `user.tool_confirmation` to allow or deny the waiting call.